# Troubleshooting: missing links, settings, and transcripts in the Claude Science desktop app

These entries apply to the standalone Claude Science desktop app. If the app itself is unreachable, the cause is its closure: access ended on December 16, 2026 (January 8, 2027 for Enterprise), and saved work has to be added to Claude at claude.ai/move-claude-science.

**The Chat paused card has no Send feedback link.**
This card appears when Claude's safeguards pause a chat. Check whether the organization has customer-managed encryption keys (CMEK) enabled. If it does, the app hides the **Send feedback** link by design.

**There's no telemetry toggle in organization settings.**
None exists there. Telemetry is turned off through device configuration, which also turns off error reports and feedback and can relocate the local data folder.

**An admin can't find a switch for web search or dictation.**
Neither has an organization setting. What organization settings do cover for the app is memory, skills, connectors, SSH hosts, Modal, model endpoints, the sandbox network allowlist, and access to previously saved Claude Science work.

**Session transcripts don't appear.**
Transcripts come from the Compliance API, which gives an organization read-only copies of its members' Claude Science sessions along with a record of Claude Science settings changes. Work through these conditions:

1. The organization must be on an Enterprise plan.
2. The Compliance API must be enabled.
3. The session must be one that is captured. Some aren't, including sessions in organizations with HIPAA compliance enabled.

This coverage is in beta.